**Q: My agent has to call a plain REST API with a secret key, and there's no MCP server for it. What's the right way in Claude Managed Agents?**

Store the key in a vault, the credential store in Claude Managed Agents (beta), as an `environment_variable` credential. That type is meant for non-MCP APIs and CLIs that need a secret. The secret is substituted at egress, which means on the outbound request.

Some setups don't fit this approach, and self-hosted sandboxes, where tools execute in your own infrastructure, are one example. In that situation, keep the secret host-side through a custom tool. The agent calls the tool, your application makes the authenticated request with the key it holds, and you send the tool result back to the session.